**What a Claude Code plugin can reach**

Your files and your shell are within reach of a Claude Code plugin, because plugins are able to run code on your machine. The release of November 13, 2026, version 2.1.325, put that statement in front of users at three points: when confirming a new plugin marketplace, when a plugin is recommended, and at installation. The reworded messages were the add-marketplace confirmations, plugin recommendation prompts and plugin install warning.